On auction nights, an antiques marketplace sometimes ends up with half-written lot descriptions. Claude's streamed text had started normally, so the hand-built HTTP client saved what it had and reported success.

The Claude API might occasionally send an error inside the event stream. During periods of high usage, for example, an `overloaded_error` can arrive:

```sse
event: error
data: {"type": "error", "error": {"type": "overloaded_error", "message": "Overloaded"}}
```

Without streaming, this condition would normally be an HTTP 529. A direct integration therefore has to watch for `event: error` and treat the description as unfinished.

The handling differs with an Anthropic SDK, where application code never receives that event. The SDK ends the stream, and the code reading the stream gets an error, so the failure has to be handled around the reading loop.